Because a Claude Agent SDK agent in plan mode (`permission_mode="plan"`) can put its plan in different places, extraction code needs an order in which to look. The message stream comes first. Write tool calls captured during streaming are examined next, and `~/.claude/plans/`, Claude's internal plan directory, is checked last. Finding nothing leads to a `RuntimeError` that lists those locations plus any attempted Write paths. This ordered search is the priority-based fallback of the Claude Cookbook's Python chief of staff notebook.